**Q: I've used the Python Agent SDK for a while and figured that a one-off `query()` hitting its turn limit would just let my loop finish quietly. Does it throw?**

It throws. When a single-shot `query()` ends with an error result, and a turn-limit error is one example, the SDK raises `ResultError`. That class requires Python Agent SDK 0.2.140 or later.

```python
try:
    async for message in query(prompt="Create a Python web server", options=options):
        print(message)
except ResultError as e:
    print(e.subtype, e.terminal_reason)
```

Here `options` is your `ClaudeAgentOptions` object, and the fragment belongs inside an async function. `ResultError` subclasses `ProcessError`, so a handler you already wrote as `except ProcessError` catches it as well. Its attributes carry the fields of the error result message.